**Q: I only want to change one setting on a BigQuery dataset. PATCH or PUT? And how do I remove a dataset along with its tables?**

Use `PATCH`. The bigquery-api skill in Anthropic's claude-tag-plugins repository lists three modifying methods for a BigQuery dataset at `/projects/{p}/datasets/{d}`, where `{p}` is the project and `{d}` is the dataset. `PATCH` is a partial update, and you send only the fields you change. `PUT` is a full replace of the dataset resource. `DELETE` deletes the dataset, and adding the parameter `deleteContents=true` drops its tables too:

```
DELETE /projects/{p}/datasets/{d}?deleteContents=true
```